Elena maintains a header allowlist on her bank's LLM gateway. She added one beta value so that the model provider could review actions from Claude Desktop, and it works for some colleagues, while those on newer versions of Claude Code get no review.

Auto mode checks, in which the provider reviews Claude's actions and risky ones are blocked, are requested with a value in the `anthropic-beta` request header. Two values exist, and a request carries one or the other:

```
anthropic-beta: dangerous-tool-use-2026-09-03
```

```
anthropic-beta: dangerous-tool-use-2026-10-15
```

The second is the one that newer versions of Claude Code send. Elena's gateway has to accept both values and pass whichever arrives through unchanged. The header is one of several required parts: `safeguards`, `safeguard_results` and the `tool_use` block IDs must pass through too.